**Is there a way to look for a flat in Singapore while chatting with Claude?**

Yes. The Claude marketplace lists a plugin called ANJU Singapore Property Search. With it you can search, compare and check Singapore homes on ANJU, the property site at anjuspace.com, from inside a conversation with Claude. It handles homes for sale as well as homes for rent, so buyers and tenants can both use it. Four types of housing are covered: HDB flats, condos, executive condos and landed houses. If you are looking for a rental condo, or weighing an HDB flat against an executive condo to buy, those searches fall within what ANJU Singapore Property Search is for.